**How many times did a skill run?**

One member who activates a skill twenty times in a day is one user but twenty uses. In the Claude API's Get Skill Usage response (`GET /v1/organizations/analytics/skills`), `distinct_user_count` answers the first question, and the second is answered by `invocation_count`, the skill counterpart of the plugin field with the same name. Daily values can be added together, and a request with `starting_date` and `ending_date` returns that total already summed. Expect null if the organization does not have invocation reporting enabled. The endpoint is limited to Claude Enterprise organizations using a key scoped to `read:analytics`.